# Operator runbook: self-hosted Claude Code runners and environments in 2.1.299

This entry is for people who run Claude Code sessions on self-hosted runners. All three changes shipped in Claude Code 2.1.299 on October 14, 2026.

## Stopping the orchestrator
The `claude self-hosted-runner orchestrator` command gained the `--shutdown-drain-sec` option, which takes a number of seconds. With it set, a SIGTERM had two effects:

- The orchestrator stopped polling.
- The poll already in flight, and any spawn hooks still running, got up to that many seconds to finish.

The value is an upper bound, so pick one that covers how long your spawn hooks take.

## Deleting an environment
In cloud sessions, deleting a self-hosted environment began turning off that environment's routines right away. Each routine showed the reason it had been turned off. Before this release the routines were left on and their runs failed. If a routine is unexpectedly off, read the reason displayed on it.

## MCP traffic and redirects
MCP (Model Context Protocol) requests in self-hosted runner sessions and cloud sessions stopped following HTTP redirects from the session's MCP proxy. A companion change covered two other destinations: requests to Anthropic-hosted MCP servers and to claude.ai's connector proxy also quit following redirects.

| Redirect | After 2.1.299 |
|---|---|
| From the session's MCP proxy (cloud, self-hosted runner) | Not followed |
| On requests to claude.ai's connector proxy | Not followed |
| On requests to an Anthropic-hosted MCP server | Not followed |
| By a connector's own server | Unaffected |